The 'connection-change' event reports meeting status in the Zoom Meeting SDK example of the Zoom plugin's Embed Meetings guide. A listener registered with `client.on()` receives a payload containing `state`. The example handles three values: 'Connected', 'Reconnecting', and 'Closed', the last of which it treats as the meeting having ended.

```javascript
client.on('connection-change', (payload) => {
  const { state } = payload;
  switch (state) {
    case 'Connected':
      console.log('Connected to meeting');
      break;
    case 'Reconnecting':
      console.log('Reconnecting...');
      break;
    case 'Closed':
      console.log('Meeting ended');
      handleMeetingEnd();
      break;
  }
});
```